A systems administrator turns on Claude Code's sandbox on a freshly imaged workstation and wonders how she would know whether it was actually running if the machine lacked something it needs.

On versions before 2.1.78, she would not have been told. When `sandbox.enabled: true` was set but dependencies were missing, the sandbox was silently disabled. Claude Code 2.1.78 fixed this as a security issue, and a visible startup warning now appears in that case. So on 2.1.78 or later, she watches the startup output for the warning. If she would rather have Claude Code stop outright, version 2.1.83 added the `sandbox.failIfUnavailable` setting, which exits with an error when the sandbox is enabled but cannot start, instead of running unsandboxed.